# Briefing: How the xlsx Skill Wants a Financial Model to Look

The `xlsx` skill, a set of spreadsheet instructions for Claude in the Excel demo of Anthropic's `claude-agent-sdk-demos` repository, specifies both colors and number formats for financial models.

## Colors

The skill calls its color scheme industry-standard. These colors apply unless the user or an existing template states otherwise.

- **Blue text (RGB 0,0,255)** is for hardcoded inputs and for numbers that users will change for scenarios.
- **Black text (RGB 0,0,0)** is for all formulas and calculations.
- **Green text (RGB 0,128,0)** is for links that pull from other worksheets within the same workbook.
- **Red text (RGB 255,0,0)** is for external links to other files.
- **A yellow background (RGB 255,255,0)** is for key assumptions that need attention or cells that need to be updated.

Four of the five conventions color the text, while yellow alone colors the cell background.

## Number formats

The skill lists these as required format rules.

- **Years** are text strings, so a year reads "2024" and not "2,024".
- **Currency** uses `$#,##0`, and headers always state the units, as in "Revenue ($mm)".
- **Zeros** all display as "-", percentages included. Number formatting produces the dash, for example `$#,##0;($#,##0);-`.
- **Percentages** default to `0.0%`, which shows one decimal.
- **Valuation multiples** such as EV/EBITDA and P/E use `0.0x`.
- **Negative numbers** appear in parentheses, so the model shows (123) instead of -123.